**Q: Our Kubernetes cluster mixes amd64 and arm64 nodes. Before I schedule anything, did both Claude Enterprise MCP tunnel images in 3.0.0 ship for both architectures?**

Yes. Release 3.0.0 of the Claude Enterprise MCP tunnel stack (December 15, 2026) contained two container images, and both were built for two platforms:

- `linux/amd64`
- `linux/arm64`

The images were `tunnel-gateway` `v1.0.0`, the proxy image, and `tunnel-client` `v0.4.9`, the tunnel client image. Since `tunnel-gateway` also ran the setup component, setup came in an image built for those same two platforms. Your Linux nodes of either architecture match the platforms of that release. For Kubernetes, the release's Helm chart was `tunnel` `3.0.0`, and you should verify the release before you deploy it.